**A review check for approval flows in Linked billing**

When reviewing code that sends a customer to approve your app, trace the error path and confirm that it contains no browser redirect. This matters for any implementation of Linked billing, the Claude Platform beta that bills Claude API requests to a customer's Claude organization, whether a developer or a coding agent wrote it. The step whose failure must stop the redirect is the pushed authorization request at the start of the approval flow.